**Skills over MCP setting (Team and Enterprise)**

**Skills over MCP**, found in **Organization settings > Connectors**, turns on skills from connectors in Claude Code for Team or Enterprise members who sign in with `/login`. An Owner turns it on, and the organization's **Plugins and skills** setting must also be on. An Enterprise organization with custom roles also turns on the **Skills over MCP** permission in **Organization settings > Roles** for each role whose members need connector skills. Enable it only if members' MCP (Model Context Protocol) servers are trusted: skill instructions or code can make Claude take unintended actions, including through prompt injection.